# Decision guide: going beyond the typed methods of the Anthropic PHP SDK

The Anthropic PHP SDK for the Claude API offers several extension points. Pick one by what you are missing.

**The endpoint has a method, but your parameter isn't documented.** Add it through `Anthropic\RequestOptions`, which works on any endpoint. Spell keys the API's way, for example `max_tokens`.

```php
use Anthropic\RequestOptions;

$message = $client->messages->create(
    maxTokens: 1024,
    messages: [['role' => 'user', 'content' => 'Hello, Claude']],
    model: 'claude-opus-5-6',
    requestOptions: RequestOptions::with(
        extraQueryParams: ['my_query_parameter' => 'value'],
        extraBodyParams: ['my_body_parameter' => 'value'],
        extraHeaders: ['my-header' => 'value'],
    ),
);
```

**The endpoint itself is undocumented.** Call `$client->request`. Authentication, retries and the client's other features still apply.

```php
$response = $client->request(
    method: 'post',
    path: '/undocumented/endpoint',
    query: ['dog' => 'woof'],
    headers: ['useful-header' => 'interesting-value'],
    body: ['hello' => 'world']
);
```

**You want to turn on a beta.** Use a beta method and pass its `betas` parameter. An `anthropic-beta` header placed in `extraHeaders` is not the way to do it.

**The same logic has to wrap all traffic.** Write middleware, which executes around each HTTP request that the client sends. The `middleware` request option takes two forms: a callable that receives the request and `$next` (the remainder of the chain), or an instance of a class implementing `Anthropic\Middleware`, whose `handle()` method accepts the same arguments.

**You only need traces.** Register an OpenTelemetry tracer provider in your application. With a provider in place, each request sent by the SDK produces a span.